**MCP Inspector (Python MCP SDK)**

The MCP Inspector is a testing tool built into the Python SDK for the Model Context Protocol (MCP). It runs in the browser and lets a developer debug and test an MCP server in real time. The server does not have to be connected to a full application first, because the inspector itself provides the interface for trying out what the server does.